**Design note: an activity feed for a coding agent on Claude Sonnet 5.6**

*Goal.* Users of our coding agent should see what it is doing while it reads and edits files. We want short status lines in the feed and no reasoning text.

*Feature choice.* Progress updates, in beta on Claude Platform, match this need: an application can surface the short notes Claude writes between tool calls and leave its reasoning hidden. We will send `display: "updates"` with the `thinking-display-updates-2026-08-18` beta. Under that setting, each `thinking` block that has text is an update, and the feed renders it. On Claude Sonnet 5.6, notes longer than a sentence or two are progress updates, while shorter remarks still arrive as `text` blocks.

*Baseline request.* Claude can skip the update before any tool call, so we will ask for updates in the system prompt, which is one way to get Claude to write them. Draft wording:

```text
As you work, write progress updates between tool calls
so the user can follow what you are doing.
```

*Reminder for quiet stretches.* The agent loop will also implement the pattern named "Reminding a quiet agent to send progress updates." It tracks how many tool-calling steps have been silent, meaning that no update came with them. Once the count reaches a threshold that we choose ourselves, the loop sends a turn-scoped system message that asks Claude for an update.

*Cost and limits.* Each note counts toward `usage.output_tokens` at its full length, although the text we receive is a summary. For exact text such as code, we will give Claude a tool that sends the user a message.